Running a one-person consultancy on a tight budget, a Japanese-speaking adviser asks whether training an AI agent in her own language puts her at a cost disadvantage against English speakers. Anthropic's case study on ChatAndBuild, a no-code platform that uses the Claude Platform, argued that it can work in her favor. ChatAndBuild reported that dense languages like Japanese could express complex application requirements in 40-60% fewer tokens, the units of text a model processes, than English equivalents. The case study called this linguistic efficiency a built-in economic advantage for non-English speakers. Its reasoning was that better token utilization means longer conversation histories, more complex context and richer agent training, all for the same cost.